The current page or everything from it onward: a list call in the Anthropic PHP SDK supports both, since Claude API list methods are paginated. Staying on the page you have means calling `getItems()`. Continuing through later pages costs additional network requests, which the SDK issues for you, and the loop includes the current page's items as well. That method is `pagingEachItem()`. Both appear below on the beta message batches list.

```php
$page = $client->beta->messages->batches->list(limit: 20);

foreach ($page->getItems() as $item) {       // current page only
    echo $item->id, PHP_EOL;
}
foreach ($page->pagingEachItem() as $item) { // current page and all later pages
    echo $item->id, PHP_EOL;
}
```